Seven kinds of advisory work each have their own skill in one Claude marketplace plugin. Ranking attrition risk falls to client-attrition-risk, behavioral profiles and relationship temperature to client-behavioral-profile, and journey dossiers to client-journey. The held-away asset pipeline comes from held-away-radar, annual review packs from household-review-pack, next-best-action analysis from next-best-action, and the two-horizon tax scan from tax-opportunity-scan. Together they make up Zocks Advisor Intelligence, whose skills all need the Zocks MCP connection.